**My Bedrock Guardrail is published. How do I get Claude Code to use it? We don't run a gateway.**

With no Claude apps gateway in the path, you apply an Amazon Bedrock Guardrail by adding its two headers to your Claude Code settings file. Put them in `ANTHROPIC_CUSTOM_HEADERS` inside the `env` block, separated by `\n`:

```json
{
  "env": {
    "ANTHROPIC_CUSTOM_HEADERS": "X-Amzn-Bedrock-GuardrailIdentifier: your-guardrail-id\nX-Amzn-Bedrock-GuardrailVersion: 1"
  }
}
```

Replace `your-guardrail-id` with your Guardrail's identifier, and set `X-Amzn-Bedrock-GuardrailVersion` to the version you published. Teams that do run a Claude apps gateway apply the Guardrail through the gateway, which has its own procedure. If you use cross-region inference profiles, enable Cross-Region inference on the Guardrail as well.